**Format of `allowedChannelPlugins` entries**

`allowedChannelPlugins`, the Claude Code managed setting that lists which plugins may register as channels (research preview), is an array. Every entry has two keys: `plugin` for the plugin's name and `marketplace` for the marketplace it comes from. The setting needs `channelsEnabled` to be `true`. This example approves the official Telegram plugin and an internal one:

```json
{
  "channelsEnabled": true,
  "allowedChannelPlugins": [
    { "marketplace": "claude-plugins-official", "plugin": "telegram" },
    { "marketplace": "acme-corp-plugins", "plugin": "internal-alerts" }
  ]
}
```